**What happens to a 200K+ token conversation left idle in Claude Code**

A Claude Code conversation of 200K+ tokens that is left idle in VS Code or in Claude Desktop's Code tab gets summarized. If the prompt cache has expired by the time the user sends another message, that message uses the summary. This behavior is called idle compaction, and it reached those two places with Claude Code version 2.1.314.